**Worked example: one fine-tuning cycle for sublease summaries**

A property law practice summarizes sublease agreements with Claude and wants output closer to its own standards. It chooses fine-tuning, an advanced technique in which Claude is trained on a custom dataset matched to the practice's legal summarization needs so that it adapts to that use case. The work has to run on Amazon Bedrock, currently the only place where fine-tuning Claude is available.

The cycle has four steps.

1. **Identify errors.** The lawyers read past summaries and set aside the inadequate ones. One summary omits a termination clause, which is a missing critical legal detail. A second treats the sublessee's duty as the sublessor's, a misunderstanding of context. A third uses legal terminology that is inappropriate for the agreement. All three are collected.
2. **Curate a dataset.** For each flawed summary, a lawyer writes the version the practice wanted. The dataset holds the original sublease alongside that corrected summary, so that Claude learns the desired behavior. A file containing only the faulty summaries would lack both required parts.
3. **Perform fine-tuning.** The model is retrained on the curated dataset.
4. **Improve iteratively.** Some time later, the lawyers notice new summaries that handle renewal options poorly. They add those agreements, with corrections, as further examples and refine the model again.

The fourth step exists because fine-tuning is not done once and finished. Each case of underperformance can become a new example, and over time this continuous feedback loop yields a model that is highly specialized for the practice's summarization tasks.